**I extract invoice fields with a schema on Claude Opus 5.6. Some invoices have no due date, but the field is required, and I get invented dates or schema failures. Should I just retry more?**

Retrying might not help, because the cause is in the schema. When a structured output or strict tool schema demands a value that your input text doesn't contain, Claude Opus 5.6 can either fabricate one or produce a response that fails to match the schema. Give the model a valid way to report the gap: make the due date optional, or let the field be `null`. Keep the prompt and schema consistent too. If your prompt says to return `null` for a missing date, the schema has to permit `null` for that field.